The apply succeeded, yet the storage check in the Claude Console fails for a hotel-booking assistant's new S3 bucket. The developer had entered one AWS region in the Console and then run Terraform against another.

With the Enterprise Frontier Safeguards (EFS) bucket Terraform file, `AWS_REGION` decides where the bucket and its KMS key are created. Anthropic recommends us-east-1, but the region entered in the Console is what counts: a bucket anywhere else fails "Test setup". Copying the region from the Console's command avoids this.

Several other mistakes halt the apply itself. It stops when `AWS_REGION` or the AWS profile sets a region different from the `region` variable. It stops, creating nothing, when the region is in AWS GovCloud (US), China or another separate part of AWS, since the Anthropic account that the roles trust exists only in standard regions. A bucket name already taken, in any AWS account, stops it too.